A `PreToolUse` hook that blocks `Agent` calls interferes with web fetching in Claude Code when the `web-fetch` subagent is in use. Claude starts that built-in page-reading subagent with the `Agent` tool, so the page isn't fetched. The fix is to turn the subagent off with an `Agent(web-fetch)` deny rule. Turn it off whenever your setup depends on Claude calling WebFetch itself.